**When to read the migration log on Kubernetes**

The migration log of self-hosted Claude Managed Agents, which covers the database schema change before servers start, may not last. On Kubernetes it can disappear once the migration's Job stops retrying. For that reason, read it during an upgrade or rollback while `helm upgrade` is still waiting. If a failed upgrade has left no log behind, rerun `helm upgrade` and read the log as Helm waits.